"Gets the stock price for a ticker." says little about when a tool applies or what comes back from it. Paired with a `ticker` property defined as just `{"type": "string"}`, it makes a `get_stock_price` definition that is too brief and leaves Claude many unanswered questions about usage and behavior. A strong `description` in a Claude API tool definition covers the tool's function, when to call it, the data returned and the parameter's meaning. For this tool, that includes stating that it returns the latest trade price in USD and describing `ticker` as "The stock ticker symbol, e.g. AAPL for Apple Inc."